**Q: I'm new to this. When S&P's tools don't return a figure, what does the tear-sheet skill have Claude put in the gap?**

A label, never a remembered number. The tear-sheet skill in the S&P Global plugin (anthropics/financial-services repository) has ten Data Integrity Rules that override everything else in the skill, and the first two answer this. Rule 1 makes the S&P Global tools the only source for financial data. Claude must not fill gaps with training knowledge, because that knowledge may be stale or wrong. Rule 2 says to label what can't be found, using "N/A" or "Not disclosed," rather than silently omitting a row.